**`usage` on pilot rows: the only input to an eval budget**

`usage` is the token data that an eval runner records for each case of a Claude-powered app. When a cost estimate is needed, derive it from the actual `usage` of the pilot, the first trial run, and from nothing else. Historical-log surveys and dataset medians are routinely 2-4× off. They do not reflect the mode flags, cache state, agentic turn count or retries that the eval really runs with.